Running a model and storing data are treated as two location questions on Claude Platform. The place where model inference happens is governed by inference geo. The place where data is kept at rest is governed by workspace geo. Taken together, these two controls form the feature called data residency.